Keeping Claude working is what a failing prompt-based hook does on Claude Code's `Stop` or `SubagentStop` event: the model evaluating the hook's prompt answers `"ok": false`, and its `reason` goes back to Claude. One exception covers conditions that no further work could ever meet. For those, the response can carry an extra flag that makes Claude Code permit the stop and end the turn. That flag is `"impossible": true`; the response below omits it, so Claude continues.

```json
{"ok": false, "reason": "what remains to be done"}
```